**Looking for an Anthropic-hosted storage option**

A developer setting up a workspace for a museum audio-guide script writer hopes to skip creating a bucket. He opens the storage choices expecting to find a default hosted by Anthropic, and sees only the option to use storage of his own.

On the **Enterprise Frontier Safeguards** card (EFS is in beta), a workspace has two storage settings: **Sealed Safety Data storage** and **Safety Case and Transcript storage**. The first decides where Anthropic sends Sealed Safety Data, which is prompts, responses and model reasoning encrypted in Anthropic's format. That setting is required, and the customer's own storage is the only thing it offers. The second decides where Transcripts and Safety Cases are sent.

Nothing is missing from his screen. He needs a bucket in his own cloud account to select under **Sealed Safety Data storage**.